# Annotated command: generating a CA for one MCP tunnel

Some Claude Enterprise MCP tunnel deployments run on a certificate authority (CA) and key that the operator supplied (`caSecret` on Helm, `--ca-dir` on Docker Compose). Only those deployments use the "replace your own CA" procedure, since it places the CA key inside the deployment. Its replacement CA comes from this OpenSSL 3 command, run in a fresh, empty directory:

```bash
(umask 077; openssl req -x509 -newkey ec -pkeyopt ec_paramgen_curve:secp384r1 \
  -pkeyopt ec_param_enc:named_curve -nodes -sha384 -days 1825 -keyout ca.key -out ca.crt \
  -config <(printf '%s\n' '[req]' prompt=no distinguished_name=dn x509_extensions=ca \
    '[dn]' 'CN=MCP Tunnel CA' '[ca]' basicConstraints=critical,CA:TRUE,pathlen:0 \
    keyUsage=critical,keyCertSign,cRLSign subjectKeyIdentifier=hash))
```

- **Outputs:** `ca.key` and `ca.crt`, written under `umask 077`.
- **Key and hash:** an EC key on `secp384r1` with named-curve encoding, and `-sha384`.
- **Lifetime:** 1825 days. The setup component issues server certificates valid for 90 days and rejects any CA expiring before then.
- **Subject and extensions:** `CN=MCP Tunnel CA`, critical `basicConstraints` of `CA:TRUE,pathlen:0`, critical `keyUsage` of `keyCertSign,cRLSign`, and `subjectKeyIdentifier=hash`.

Why not reuse the company CA? The key becomes readable by whoever can read the namespace's Secrets on Kubernetes, or `data/` on Docker Compose. A CA made for this tunnel alone keeps the company key out of that location.

The command is the second move in a fixed sequence. Before it, you note the outgoing CA's fingerprint. After it, you register the new CA on the tunnel with an Owner, issue a server certificate from it, verify that certificate and restart or reload the proxy. You then transfer `ca.key` from the directory where you generated it into your secrets manager and test with a tool call. The Owner revokes the old CA last, once that test has passed.